An assumption like out-year gross margin may be the analyst's own call when management gave no guidance on it. One way to show the range is three cases, best, base and worst, laid out in a new workbook tab named Scenarios. Claude for Excel builds these on request. The timing matters: the user signs off on the model's assumptions first and asks for the scenarios afterward.